`onTranscriptData` and `onChatData` are the two text callbacks on an `@zoom/rtms` client, as shown in the partner-built Zoom plugin's RTMS SDK Quickstart. Both take `(buffer, timestamp, metadata)`. The first delivers Zoom's real-time speech-to-text, and the second delivers chat messages. Each buffer is decoded with `toString('utf8')`, and `metadata.userName` names the speaker or sender.

```javascript
client.onTranscriptData((buffer, timestamp, metadata) => {
  const text = buffer.toString('utf8');
  console.log(`[${metadata.userName}]: ${text}`);
});

client.onChatData((buffer, timestamp, metadata) => {
  const text = buffer.toString('utf8');
  console.log(`[Chat] ${metadata.userName}: ${text}`);
});
```